**Q: Push notifications in MCP obviously touch the transport. So can I take my wire format proposal to the Tasks and Events Working Group?**

That proposal belongs elsewhere. Changes to the Model Context Protocol (MCP) transport wire format or session model are out of scope for the Tasks and Events Working Group because the Transports WG owns them. You are right that the topics overlap, and the two groups coordinate on transport-specific delivery behavior. Delivery and ordering guarantees depend on what a transport can do, and callback semantics must be coherent across stdio, Streamable HTTP, and future transports. A question about event delivery semantics fits Tasks and Events, while a change to the wire format or sessions goes to Transports.